An administrator at an engineering consultancy finds that one of the organization's security sign-offs has ended, and none of his fellow admins remembers removing it. He wants to know whether a person did it.

The Compliance API answers through the `action` field of the `org_security_control_attestation_updated` activity, available from `GET /v1/compliance/activities`. The value `lapsed` means the attestation, the statement about a security control, was ended automatically and not by an administrator.

Two cautions apply when he reads the timeline. A `lapsed` activity can be later than the change that actually ended the attestation, so its timestamp does not necessarily mark the moment of the cause. Also, a change that could end an attestation was not always followed by this activity, so the absence of a `lapsed` entry does not prove that an attestation survived.